**A pairing conversation about what makes a session run**

Two engineers were reading Python code that used Claude Managed Agents, the beta feature behind the header `managed-agents-2026-04-01`.

"We call `client.beta.sessions.create` with an agent and an environment," said Priya, who was new to the platform. "Is the agent working once that returns?"

Tomás shook his head. "Our call has no `initial_events`, so the session is only registered. It tracks progress like a state machine, and events are what make the execution happen."

"Then creating it early buys us nothing?"

"It buys one thing. The environment's sandbox starts provisioning the moment the session exists, so the first tool call isn't held up by that step."

Priya asked how the task gets in, and Tomás scrolled to this call:

```python
client.beta.sessions.events.send(
    session.id,
    events=[
        {
            "type": "user.message",
            "content": [
                {"type": "text", "text": "List the files in the working directory."}
            ],
        },
    ],
)
```

"The session ID goes first, followed by the `events` list," he said. "Notice that `content` on the `user.message` event is a list with a `text` block inside it."

"And if I already know the task when I create the session?"

"That's the other route. Put the first event in `initial_events` on the create request. A non-empty list starts the agent loop in that same call, and the session is created in the `running` status. Java and PHP spell the field `initialEvents`, while C# and Go use `InitialEvents`."

Priya added a comment that most such samples need changes on Amazon Bedrock.